**Is the "major one-off" review flag in claude-for-legal's written-consent skill only for M&A deals?**

It is broader than that. M&A transactions (acquisition, merger, asset purchase, investment) are the first of eight items in the category "Review flag — major one-off, outside counsel prudent". The others are a new financing round or debt facility; equity issuance to a new investor; a change-of-control provision or trigger; approval of an agreement that itself requires board approval under the company's charter or stockholder agreements; dissolution, winding down or a bankruptcy filing; a material real estate transaction; and any action that will appear as a board approval exhibit in a future financing or M&A data room.